The validation applied to `initial_events`, the events attached to a session create request in Claude Managed Agents (beta), is all-or-nothing. If any single event fails, the platform rejects the whole request and creates no session. There is no outcome in which the valid events are kept and the invalid one is skipped, so a session never starts out with just part of its list.